"Not eligible" appears twice in the status of Claude Managed Agents sessions that go on answering messages during a tool call: once for HIPAA and once for zero data retention (ZDR). Only the ZDR entry has a carve-out, and it covers self-hosted Managed Agents under Legacy ZDR. The beta feature behind such sessions is async tools, and the endpoints named as applicable for these statuses are `/v1/environments`, `/v1/agents`, and `/v1/sessions`.